Why is a memory still in its store after the agent removed the file? On a self-hosted Claude Managed Agents environment (beta), check what happened next. If the session went idle, an SDK worker uploaded changes but deleted nothing. If someone stopped the worker gracefully mid-session, or stopped the session's work item, no deletion was sent either, so only one processed by an earlier sync would have taken effect. Removal from the store needs a later sync that finds the file still missing, on a worker whose `memory_sync_deletions` setting is `"enabled"` (the default).